Three tools, `search`, `introspect` and `execute`, make up the full tool list of one legal connector on the Claude marketplace. That connector is Sandstone's, which carries the tagline "Find and manage legal requests" and lets users look up past matters and agreements or create and update work from within a conversation with Claude.